**Q: My Claude Max subscription renews on the 18th. Will my Console organization's monthly spend cap start over that day too?**

No, two separate clocks are involved. The organization's monthly spend cap for the Claude API resets on the first of each calendar month, whatever your renewal date. The API credits included with a Max, Ultra, or Team plan refresh on the plan's billing cycle, or monthly for annual plans.

In your case, new credits arrive shortly after the payment on the 18th is processed, while the cap keeps counting everything spent since the 1st. Usage paid with those credits counts toward the cap, so one billing cycle's credits can be spent across two calendar months' caps.